**Would moving retrieved content into the system prompt be better?**

*My agent pulls data from a third-party API and reads user uploads. I assumed the `system` prompt was the best home for reference material.*

For that material it is the wrong place. Webpages, inbound email, user uploads and third-party API responses come from outside your control, so treat them as untrusted. An attacker who can influence such content might embed instructions that try to redirect Claude, an attack called indirect prompt injection. In Claude API requests, keep untrusted content inside `tool_result` blocks, the blocks that return a tool's output, and out of both `system` prompts and plain user `text` blocks. Further hardening against prompt injection is available beyond this placement rule.